`NewToolRunner`, a method of `client.Beta.Sessions.Events` in the Anthropic Go SDK, produces a session tool runner with a deliberately narrow job: running allowed custom tool calls for a Claude Managed Agents session, sending their results and reconnecting. Two things lie outside that job. The runner sends no tool confirmations, and it does not show you the agent's messages. An event loop that you write has to run beside it and cover both.